A bookkeeping app lets its reconciliation agent work on material tied to one customer's session. The TypeScript developer guessed the method name from the pattern used for sessions, wrote `create`, and found that no such method exists for attaching things to a session.

In Claude Managed Agents (beta), these attachments are session resources, and they use `add` in place of `create`. Python and TypeScript provide:

- `client.beta.sessions.resources.add`
- `client.beta.sessions.resources.retrieve`
- `client.beta.sessions.resources.update`
- `client.beta.sessions.resources.list`
- `client.beta.sessions.resources.delete`

Go follows the same verb, with `client.Beta.Sessions.Resources.Add` instead of `New`, alongside `Get`, `Update`, `List` and `Delete`.

Session resources have no archive method. When the app no longer needs one, it calls `delete`, even though the session itself supports both `delete` and `archive`.